AES-256-GCM protects the website passwords you store for Claude while they're at rest, with a separate Anthropic-held key for every login. The passwords are encrypted in transit too, and an Anthropic-held key also encrypts usernames. Choosing "Ask every time" encrypts the password a second time, under a key unlocked by your passkey that Anthropic doesn't hold. This is the encryption design of saved logins, the beta feature for Claude's browser sign-ins that is gradually reaching Pro, Max, and Ultra plans in the US.